**Checking whether a file on the Claude API can be downloaded**

An application that lists files and wants to show a download button only where it makes sense can decide from the file's metadata. Each FileMetadata object from `GET /v1/files`, the Claude API's List Files endpoint, may include a true-or-false flag for this purpose, named `downloadable`. A value of `true` means the file can be downloaded, and `false` means it cannot. The flag is optional in the object and defaults to `false`.